Lena, a business-intelligence analyst, sees read and write call totals for connectors climb in steps between late May and early June 2026, and she is about to report a surge in adoption. Before doing so she should check when each Claude product began to be classified. In the Claude API's Get Connector Usage endpoint (`GET /v1/organizations/analytics/connectors`, Claude Enterprise plan, `read:analytics` key), read/write classification of tool calls is forward-only per surface:

- Claude in Office from 2026-05-29
- Claude Code from 2026-05-30
- claude.ai from 2026-06-01
- Cowork from 2026-06-02

The fields `read_call_count`, `write_call_count` and `unclassified_call_count` therefore cover more surfaces on each of those dates, and 2026-06-02 is the first day on which all four are classified. One exception remains after that: calls from Cowork clients that predate annotation forwarding land in `unclassified_call_count` rather than in the read or write bucket.